**Q: We're on a Team plan. `claude mcp add --web` told me `Claude Code didn't find that address` and quit. Do I need an admin?**

Possibly, but look first. On Team and Enterprise plans (Claude Code v2.1.332 or later), that message and `Claude Code couldn't check this address` are handled the same way. Open claude.ai/customize/connectors and search for the connector. If it's listed, connect it, then run `/reload-plugins` in an open session or start a new one. If it isn't, ask an Owner to add it in **Organization settings > Connectors**, or add it there yourself if you can, and run the command again.

A related message, `claude.ai doesn't list`, means waiting on your organization: rerun the command once the connector has been added.